Setting up the HealthEx connector, which links Claude to personal health records, takes five steps for an individual user. In Claude.ai or the Claude Desktop App, open Settings > Connectors, find "HealthEx", click "Connect", and choose whether to grant Claude permission to access HealthEx. Then follow HealthEx's instructions for CLEAR-powered identity verification and explicit, revocable consent. Initial setup cannot be completed from the Claude Mobile app. The connector is available to Pro, Max, and Ultra users in the United States.